# secrets.json as mcpdo's fallback store

`secrets.json` is the shared file that the MCP Inspector's mcpdo tool (v2) uses for secrets on a host with no OS keychain. It is plaintext unless you supply a key. mcpdo never picks the memory store as its automatic fallback, because its front-end commands and the `mcpdod` daemon are separate processes and a per-process store could not carry a token between them. Setting `MCP_INSPECTOR_SECRET_STORE=memory` explicitly still wins. The store warning is printed once per `connect`, not on every command.